**Troubleshooting: an action button returns `success: false`**

This entry covers `ActionsManager.executeAction(instanceId, context)`, the TypeScript method that runs one-click actions in the email-agent demo (anthropics/claude-agent-sdk-demos, Actions Specification v2). An instance is an action that the agent created with specific parameters, and a template is the module whose handler runs it. The `message` in the result points to the cause.

**`Action instance not found`.** No instance is stored under that ID. One cause is the optional `pruneInstances(maxAge = 3600000)` method, which deletes instances whose `createdAt` is more than `maxAge` milliseconds old. With the default of one hour, a button clicked after its instance was pruned produces this message. Passing a larger `maxAge` keeps instances longer.

**`Template "<templateId>" not found`.** The instance exists, but no template is loaded under its `templateId`. Look at the console output from template loading. A module is registered only when it exports a `config` with an `id` and a `handler` that is a function. Otherwise the manager warns `Invalid action template <filename>: missing config or handler` and skips it. A file that fails to import is logged as an error while the other templates continue to load, so one broken file can be easy to miss. Templates are keyed by `config.id`, so confirm that it matches the instance's `templateId`.

Neither of these two failures appears in the execution log, because both return before the logging step.

**`Action failed: <error>`.** The handler ran and threw. `executeAction()` catches the error and doesn't rethrow it, so a `try`/`catch` around the call won't see it; check `result.success`. The manager also calls `context.log(..., "error")` and records the failed run, including the error message, in the execution log.